**Which Compliance API endpoints fetch artifacts and project documents?**

Each has a content endpoint and a metadata endpoint in the Claude Enterprise Compliance API.

Artifacts are versioned documents, such as code or Markdown, that the assistant generated or updated in a chat. Take the `version_id` from an entry in a message's `artifacts` array. Pass it to Download artifact content for that version's text, or to Get artifact metadata if you need only the metadata.

Project documents are attachments of type `project_doc`, whose IDs come from the project attachments endpoint. Pass the attachment's ID to Get project document content for the plain text, or to Get project document metadata for metadata alone.